Fatima manages build infrastructure and worries about jobs that keep running long after they should have stopped. Before approving an AI coding step for her team's repositories, she asks what mechanism limits how long it can run.

The step in question is the Claude Code base action, the GitHub Action in the `base-action` directory of anthropics/claude-code-action that runs Claude Code within GitHub workflows. According to its CLAUDE.md, the action enforces timeouts through a `timeout` command wrapper. In other words, the `timeout` command is wrapped around the run and is what enforces the time limit.

The CLAUDE.md lists this among the action's important technical details, alongside the location of the execution logs, which are output as JSON to `/tmp/claude-execution-output.json`. When Fatima reads the action's code to see how timeouts are handled, the `timeout` wrapper is the thing to look for.